**`client.organization` isn't there in my Go SDK. Too old?**

*On Claude Go SDK 1.76. Teammates on Ruby and PHP want to know their numbers too.*

You're below the release that brought it. The Admin API methods left beta under `client.organization` (SDKs) and `ant organization` (CLI) in these September 30, 2026 releases:

| Client | Version |
|---|---|
| Go SDK | 1.77.0 |
| Ruby SDK | 1.75.0 |
| PHP SDK | 0.53.0 |
| Python SDK | 1.10.0 |
| TypeScript SDK | 0.130.0 |
| C# SDK | 12.52.0 |
| Java SDK | 2.67.0 |
| `ant` CLI | 1.37.0 |

Move to Go SDK 1.77.0. Each of these releases also kept the beta paths, `client.beta.organization` and `ant beta:organization`.